**Does `claude plugin details` show which tools a plugin pre-approves?**

*I thought it only listed components and token costs. A colleague says their output shows shell commands too, but mine doesn't.*

Your colleague is seeing the `Permissions` section of the `claude plugin details` output. It lists three things: the tools that the plugin's skills and commands pre-approve, the shell commands those skills and commands run, and the plugin's hook commands.

Two conditions apply to that section. It requires Claude Code v2.1.349 or later, and it also requires feature-flag fetching. If `Permissions` is absent from your output, check both conditions, starting with your Claude Code version, and then run the command again:

```bash
claude plugin details formatter
```